A developer building a tool that debugs failed deployments split the job up: a strong Claude model writes a plan, cheaper models carry out pieces, and the results are stitched together. Each step depends on the previous finding, and the logs fit in one request.

The setup is the orchestrator pattern, where a frontier coordinator plans and delegates to cheaper workers, and this workload is the kind on which it loses. When work is one dependent chain, or fits in a single context, the orchestrator pays for a plan, a handoff and a merge that a single model gets for free.

In every such case Anthropic measured, the coordinator's model alone at lower effort came out ahead. The developer should drop the workers, run the coordinator's model by itself on the Claude API, and sweep effort downward against an eval.